**Q: I'm about to rewrite our team's skill so that it works in Code Review: removing the `!` commands, hardcoding `$ARGUMENTS`, dropping links. People use this skill daily in Claude Code. Is that safe?**

Not for those daily users. Changing a skill's `!` commands, `$ARGUMENTS`, or links to suit Code Review also changes how the skill works in Claude Code.

Since your team relies on those features, leave the skill as it is. Copy its guidance into a file at the repository root beside `REVIEW.md`, adapt the copy for reviews, and include the copy in place of the skill:

```markdown
# Review instructions

@review-api.md
```

Merge the new file into the protected branch that `REVIEW.md` is read from, because Code Review expands includes only there.